A sales representative has two Claude accounts: a personal one under his personal email, and a work one under his work email, which is on a domain that his employer's Claude Enterprise organization has verified. One evening he signs in to the personal account and tries to connect his work Gmail to sort customer replies.

The outcome depends on the Enterprise setting "Restrict verified-domain connectors to your enterprise." When it is off, he can connect the work Gmail from his personal account, which moves company information outside the organization's controls. When it is on, he can't connect the work Gmail from the personal account. He can still connect it from his work Claude account, which keeps company information inside the organization's controls. With the setting on, he signs in to the work account and connects Gmail there.